**`input_type` for retrieval with Voyage AI**

`input_type` is an argument of `embed()` in the `voyageai` Python library that specifies whether a text is a document or a query. In retrieval, where you search a corpus for the text most relevant to a question, the corpus is embedded with `input_type="document"` and the question with `input_type="query"`.

```python
import voyageai

vo = voyageai.Client()
documents = ["Sample text 1", "Sample text 2"]
query = "When is Apple's conference call scheduled?"

doc_embds = vo.embed(documents, model="voyage-4", input_type="document").embeddings
query_embd = vo.embed([query], model="voyage-4", input_type="query").embeddings[0]
```